A backend engineer wants her Python agent to plan a refactor on one model, then carry it out on another with a different permission level, all in one conversation. Her loop over `query()` gives her nothing to call between the steps.

In the Python Claude Agent SDK, `query()` returns a plain iterator, so the setters live on `ClaudeSDKClient`. She reads the first response, changes the model and the permission mode (what the agent can do without approval), then sends the next prompt. `AssistantMessage.model` shows which model answered.

```python
options = ClaudeAgentOptions(model="claude-sonnet-5")

async with ClaudeSDKClient(options=options) as client:
    await client.query("Plan the refactor")
    async for message in client.receive_response():
        if isinstance(message, AssistantMessage):
            print(message.model)

    await client.set_model("claude-opus-5")
    await client.set_permission_mode("acceptEdits")

    await client.query("Apply the plan")
    async for message in client.receive_response():
        if isinstance(message, AssistantMessage):
            print(message.model)
```

After the switch, the next request recomputes the conversation uncached.